A single run of a Duvo agent can cover a whole procurement task in one session. Anthropic's case study gives an example of what such a run might do: log into a supplier portal, extract delivery status for 50 purchase orders, cross-reference against SAP, and identify discrepancies. It would then check contract terms, decide whether to escalate or auto-correct, send follow-up emails, and log the outcome. Duvo builds these agents on Claude for large retail and CPG companies.